**Choosing a credential for a Claude Code script**

Scripts that run Claude Code without a browser can often use the token from `claude setup-token`, but one flag rules that out. In that case the working options are an API key in `ANTHROPIC_API_KEY` or an `apiKeyHelper` script, which suits dynamic or rotating credentials. The flag is `--bare`: it starts bare mode, where a value in `CLAUDE_CODE_OAUTH_TOKEN` is ignored.